A fertility clinic's engineers turned on Anthropic's patient-data protections for their appointment assistant. Their marketing analytics script, which runs in the same organization and touches no patient data, now gets a `400` error like this one:

```json
{
  "type": "error",
  "error": {
    "type": "invalid_request_error",
    "message": "The requested features are not available for HIPAA-configured organizations: code_execution."
  }
}
```

HIPAA readiness, the Claude API arrangement for protected health information (PHI), is enforced at the organization level. The error means that the request includes features that aren't eligible under it, and the message names them. A company that needs both HIPAA-ready and general-purpose API access must use a separate organization for each.

The appointment assistant stays in the HIPAA-enabled organization. The analytics script either drops the named features and retries, or moves to a second organization. Switching HIPAA readiness off isn't an option, because the configuration is permanent.